**Features and scopes: two separate prerequisites for the Zoom MCP server**

The partner-built Zoom plugin in Anthropic's knowledge-work-plugins repository bundles connectors to Zoom's MCP servers, which expose Zoom meetings, recordings and documents to Claude as tools. Its OAuth setup guide describes two kinds of preparation that are easy to confuse.

One kind concerns content. Smart Recording and Meeting Summary are Zoom AI Companion features, and the guide calls them feature prerequisites for useful semantic meeting search, meeting assets and transcript-rich recording content. Both are switched on in the Zoom web portal at **Admin → Account Management → Account Settings → AI Companion**.

The other kind concerns permission. OAuth scopes are the granular permissions added to the Zoom app and approved by the user who authorizes it. The guide warns that turning on Smart Recording and Meeting Summary does **not** replace these scopes. What the two settings affect is whether useful recap and transcript content exists for MCP retrieval.

| | AI Companion settings | OAuth scopes |
|---|---|---|
| What they govern | Whether useful recap and transcript content exists | Which MCP tools the token is permitted to use |
| Where they are set | Zoom web portal, under AI Companion | On the Zoom app |

The guide gives a direct test for the scope side: running a simple tool such as `recordings_list` verifies that the token carries the correct MCP scopes. When the client exposes protocol inspection, the guide also says to treat `tools/list` as the authority for the live catalog of Zoom MCP tools.